**First week with the Claude API. My app translates product descriptions into Spanish. Do I need to set up tools for that?**

No. Tools let Claude request operations that your code or Anthropic's servers run, and translation involves no such operation. Claude can do it from training alone, which also holds for summarization and general-knowledge questions; none of these needs a tool round trip. Tool use is likewise a poor fit for one-shot Q&A with no side effects, since a tool has nothing to do when nothing has to run. Send the description in a normal request and read the translated text. If the app later had to write translations into your catalog database, that side effect would call for a tool.